**Fetching remote schemas for MCP tools, with safeguards**

Some operators need a Model Context Protocol (MCP) implementation to load schemas that a tool references over the network. That is permitted only as a feature that ships turned off and is enabled on purpose. The recommended safeguards are a host allowlist (failing that, refusal of loopback, link-local and private network addresses), timeouts, size limits and a log of each dereferenced URI. SEP-2106, created 2026-01-06 and Final, defines this opt-in mode for non-local `$ref`s, with off-by-default as a MUST and the safeguards as SHOULDs.